William Lowe, CEO of the cloud security monitoring company Panther, described the work of Panther's AI agents in Anthropic's case study: "Our AI agents triage alerts, write queries, summarize context, and add compliance-ready comments within the customer's own trusted environment." He said this leads to faster response times, less manual toil and stronger security outcomes. The agents are built on Claude in Amazon Bedrock.